Someone holding a Claude Enterprise analytics key generally cannot learn what members named their own skills, which covers private skills and skills in personal plugins. The name becomes visible in a single case, when the owner used the skill from Claude Code or Cowork within the period requested, and what appears is the name that client reported then. The field that behaves this way is `skill_display_name` in the beta Get Skill Usage response (`/v1/organizations/analytics/skills`), which stays null for these skills in every other case.